Global and multi-region endpoints are the two ways to call Claude Sonnet 5.6 on Claude Models on Google Cloud (Google managed). Regional endpoints on that platform do not serve the model. The restriction is a breaking change for code that moves to Claude Sonnet 5.6 from Claude Sonnet 4.6, Claude Sonnet 4.5, Claude Sonnet 4 or Claude Haiku 4.5, so the endpoint setting in such code needs review along with the model ID `claude-sonnet-5-6`.